The `wrap-up` skill in anthropics/launch-your-agent has one required dependency and one optional one. It requires a `./my-agent/` folder produced by the `/launch-your-agent` skill; when no such folder exists, Claude is told to say so, stop, and point the founder at `/launch-your-agent`. The optional item is an `ANTHROPIC_API_KEY` in `my-agent/.env`. Without that key the wrap-up still proceeds, but it is describe-only and cannot show the live status of the Claude Managed Agent.